# Worked example: resuming an interrupted Claude reply

A networking app asks Claude, through the Claude Platform Messages API and the Anthropic Python SDK, to "Explain what a load balancer does, in three short paragraphs." Partway through the streamed reply, the connection drops. An error event sent by the API during a period of high usage would interrupt the stream as well.

The app planned for this. It added each arriving piece of text to a variable named `partial` and caught the error that the interruption raised, so the saved text is still on the user's screen. The original prompt is in `question`, and `client` is an `anthropic.Anthropic()` instance.

To get the rest, the app sends a new request with two user messages. The original question goes in the first. The second carries the saved text along with a request to continue, and its wording here is only an example.

```python
resumed = ""

with client.messages.stream(
    model="claude-opus-5-5",
    max_tokens=1024,
    messages=[
        {"role": "user", "content": question},
        {
            "role": "user",
            "content": f"Your reply was cut off after this text:\n\n{partial}\n\nContinue from there.",
        },
    ],
) as stream:
    for text in stream.text_stream:
        resumed += text
```

The last step is to join `partial` and `resumed` into one reply, and the correct join depends on where the break fell. Suppose the saved text ends with "appears as" and the resumed text opens with "a single". That break sits between two words, so adding a space gives "appears as a single". Now suppose the saved text ends with "and distri" and the resumed text opens with "butes". A space would split the word, so the app adds nothing and gets "and distributes".